A smaller Claude model usually offers a shorter time to first token (TTFT) and a higher output speed. Those two advantages do not guarantee a faster task on the Claude API. If the smaller model writes several times as many tokens, or needs more calls to finish, it can give the speed back. A faster model is therefore not automatically a faster task.